**Test case specification: Continue with Claude on the connector test page**

*Feature under test:* sign-up from your connector (Signing in with Claude, beta), the **Continue with Claude** dialog box that Claude shows to people adding your connector.

**Preconditions**

- A Claude account able to add connectors, ideally on a Free, Pro, Max or Ultra plan. With a Team or Enterprise account, the test might be blocked, or it might add the connector for the entire organization.
- Your product holds no account with that Claude account's email address, so the run creates a fresh one.
- The browser has no active login to your product.
- Your changes are deployed to the authorization server that your listing uses.

**Entry point**

In the Claude Console, open the **Settings** tab of your live server's OAuth app and locate the connector under **Connectors**. To test as the account signed in to the Console, click **Test sign-in** on the row. For any other account, choose **Copy test link** in the row's menu and open that link as the other account.

| Case | Actions | Expected result |
| --- | --- | --- |
| New user | Click **Connect**, click **Continue with Claude**, finish connecting | The pages match those on your test server |
| Returning user | Log out of your product, click **Test again**, click **Continue with Claude**, finish connecting | The account created in the first case |
| Login page | Log out again, click **Test again**, click **Use a different login**, click your Claude sign-in button, finish connecting | Your login page appears, then the same account |

**Teardown**

Remove the connector from Claude, delete the account that the run created in your product, and log out.